**We run Python and Java services on SPIRE and want to drop the spiffe-helper sidecar everywhere. Will the Anthropic SDKs allow that?**

For Python yes, but Java can't use the mechanism that replaces it. An Anthropic SDK can obtain a JWT-SVID, the SPIFFE identity token exchanged for Claude API access, in two ways.

The first is a file that spiffe-helper keeps up to date. It takes the least code and works in every SDK language.

The second is a token provider that fetches the JWT-SVID from the SPIFFE Workload API, which makes spiffe-helper unnecessary. It requires a Workload API client library in your application's language, and Python and Go have mature ones.

The Java SDK doesn't accept a token provider, so your Java services must read the JWT-SVID from a file.